**Worked example: building a buy list with `restock`**

Suppose a shop owner uploads a CSV of sales history and stock on hand to `restock`, a skill in Anthropic's Small Business plugin. The file covers three items: a steady seller, an item with no sales, and an item that was out of stock for part of the period.

In Step 1, `restock` invokes another skill, `inventory-planner`, which accepts sales history and stock on hand from Shopify, Square, NetSuite, or a CSV of both. It returns 7-day and 28-day velocity (rate of sale) per item, conservative stockout dates, a sized 60-day reorder with dollar costs, and a separate slow-mover list. All of the math belongs to `inventory-planner`: the two velocity windows, the distortion handling, the lead-time comparison and the seasonality rule. `restock` tells Claude not to redo any of it.

*The steady seller.* It gets both velocity figures and a stockout date. If it is on the buy list, its line shows velocity, days of cover, lead time, quantity and cost.

*The item with no sales.* A zero-velocity item is never a reorder candidate. It appears as a slow mover with the cash tied up in it, so that dead stock can be cleared instead of bought again. The skill puts it this way: "No sales means stop buying, not buy more."

*The item that was out of stock.* The empty-shelf period counts as suppressed demand, not zero demand. Treating it as zero would under-order the item forever.

Before anything is drafted, the buy-list gate applies. The skill tells Claude to show the total dollars and the count of items about to stock out. The owner then approves the list, trims it, or changes quantities.